A shared Java service executes tool calls for Claude Managed Agents sessions that several other teams start. Some of those sessions pause for each result and others carry on, and the service's author has been guessing which is which from team names in a spreadsheet.

The session itself holds the answer. Every Managed Agents session response includes `async_tools`, the setting that determines whether the agent can keep working while calls run. Its value is `{"type": "enabled"}` or `{"type": "disabled"}`. Code that handles a session it didn't create should check that field, since async tools change how a client must answer calls.

One exception matters here. A self-hosted Claude Managed Agents server leaves the field out, and reading it there throws an error in the Java, C# and PHP SDKs. The service should skip the read for sessions on such a server, where async tools stay off.